**A one-line check from the terminal**

Sam, a solo developer at a small startup, wants to confirm from the command line that the company's trace collector accepts data from its Claude organization. Writing a whole program for one check seems excessive, and Sam is unsure what JSON body the request would need.

No body is needed. The Claude API's beta Test a Telemetry Destination endpoint takes an empty POST, and curl is enough. Sam sets `DESTINATION_ID` to the destination's ID, which starts with `tdst_`, and `ANTHROPIC_API_KEY` to the API key:

```bash
curl https://api.anthropic.com/v1/organizations/telemetry_destinations/$DESTINATION_ID/test \
    -X POST \
    -H 'Content-Length: 0' \
    -H 'anthropic-version: 2026-10-21' \
    -H "Authorization: Bearer $ANTHROPIC_API_KEY"
```

`Content-Length: 0` declares the empty body, and the key travels as a bearer token. One `anthropic.test` span is sent. Sam reads `result.type` in the reply, because the status is 200 for both `success` and `failure`.